**Q: Is a Claude API 529 just another name for hitting my rate limit?**

No. Exceeding your own requests or tokens per minute yields a 429. HTTP 529, with error type `overloaded_error`, means the API itself is temporarily overloaded, because demand is high or service capacity has been reached.

The fix is to retry with exponential backoff, lengthening the pause after each failure. If you call the API through an Anthropic SDK, 529 falls under the 5xx errors that it retries automatically (default `max_retries=2`).

There is one platform-specific case to know. On Amazon Bedrock and Vertex AI, Claude Opus 5.6 and Claude Sonnet 5.6 also return a 529 when your organization has used up its share of time for compiling JSON output schemas.